**`order_by` values on each analytics endpoint**

`order_by` selects how rows are ranked in Claude Platform's beta Usage and Cost Analytics API, and its options depend on the endpoint.

| Endpoint | Default | Other values |
|---|---|---|
| `GET /v1/organizations/analytics/usage` | `total_tokens` | `output_tokens`, `uncached_input_tokens`, `requests`, `time` |
| `GET /v1/organizations/analytics/cost` | `amount` | `list_amount`, `time` |

Only `time` appears in both lists. A metric ranks the largest rows first unless `order=asc` is sent.